The status light on a satellite-imagery company's transcript exporter is green, yet the archive has not grown since yesterday. Its health check only lists the Claude sessions that staff ran on their own machines, and that call keeps succeeding.

A list call cannot detect this failure. When an organization's customer-managed encryption key cannot currently be used, the Claude Compliance API still lists local session metadata, but requests for local session transcript content return 503 Service Unavailable. Local sessions are sessions on users' machines.

The health check should also fetch one transcript and report its status. When listing works and content returns 503, the state of the customer-managed key is the thing to examine. The exporter should keep the affected sessions marked as pending and not as empty or deleted, then request their content again after the key is usable.